# Review comments on a draft Enterprise Frontier Safeguards plan

The draft under review comes from a company with a Business Associate Agreement (BAA) with Anthropic and no Legacy Zero Data Retention (ZDR). It proposes adopting Enterprise Frontier Safeguards (EFS), which is in beta on Claude Platform.

> Line 1: Our BAA extends to EFS, so protected health information (PHI) may flow through EFS workspaces.

This is incorrect. The BAA doesn't cover EFS, and EFS isn't a HIPAA-eligible service. PHI must stay out of any workspace that uses it. Holding a BAA also leaves the access rule unchanged: accepting the terms grants EFS only to organizations that don't process PHI.

> Line 2: As a fallback, keep PHI in a second workspace of the same organization with EFS off.

Workspace separation falls short. Anthropic keeps a no-PHI record when a company confirms that an organization doesn't process PHI, and that record excludes PHI from every part of the organization. PHI workloads need an organization that doesn't get EFS.

> Line 3: Turn on HIPAA readiness in the EFS organization next quarter.

The no-PHI record prevents this, because an organization that carries it can't turn on HIPAA readiness.

> Line 4: Attach a customer-managed key as a trial and detach it if it causes trouble.

A trial isn't possible, since attaching the key is permanent. It also turns off some features and can permanently enable Access Transparency, which records Anthropic personnel access to covered data. The key is optional.

**Requested revision:** use two organizations. EFS runs in one where no workspace contains PHI, and the PHI workloads run in a separate one with HIPAA readiness turned on.